"Claude IT Setup for Nonprofits" is an Anthropic webinar that shows administrators where each setting is found in the Claude admin console, the place where an organization's Claude controls live. The session also separates out the settings that call for a decision from leadership before the administrator changes them.